A code-migration service converts old repositories with Claude Managed Agents sessions, and it starts a test build whenever a conversion ends. Once in a while a repository stays "converting" forever, although its session ended long ago. The only thing that advances a job is the incoming `session.status_terminated` notification.

Webhooks alone cannot guarantee that an application sees every transition. An event is dropped silently after at most three failed attempts, and events emitted while the endpoint was disabled or unsubscribed never arrive. The remedy is reconciliation: comparing local records with the platform's state by listing or fetching the resource. A periodic job using the Python SDK can revisit unfinished work:

```python
for job in unfinished_jobs():  # your own database query
    session = client.beta.sessions.retrieve(job.session_id)
    sync_job_state(job, session)  # your own update logic
```

The webhook remains the fast path, and the sweep catches what it misses. `session.status_terminated` fires on completion or on error, so it does not prove success.